# Reading dated identifiers in the Anthropic Go SDK

Several tool, beta and model identifiers in anthropic-sdk-go contain a date. That date is part of the name and often differs from the date of the SDK release that added support, so it is not a reliable way to pick a version.

Tools show the gap. `text_editor_20250429` was added in 1.3.0 on 2025-06-03, and `text_editor_20250728` in 1.7.0 on 2025-08-05. Support for `code-execution-2025-08-26`, written with hyphens, came in 1.10.0 on 2025-09-02. For `web_fetch_20250910` the dates match, since 1.12.0 was released on 2025-09-10.

A beta name follows the same pattern: `context-1m-2025-08-07` was added in 1.9.0 on 2025-08-12.

Model names vary. `claude-opus-4-1-20250805` arrived in 1.7.0 on 2025-08-05, the release that also removed older deprecated models. Later identifiers such as `claude-sonnet-4-6` (1.23.0, 2026-02-17) and `claude-mythos-preview` (1.31.0, 2026-04-07) carry no date. Claude Sonnet 4.5 was added between them and Opus 4.1, in 1.13.0 on 2025-09-29.

Other features from the same months can be located only by version number. Search result content blocks were added in 1.5.0 (2025-07-03) and were listed again in 1.8.0 (2025-08-08). The 1 hour TTL (time to live) for cache control became generally available in 1.10.0, alongside the code execution tool version above. Documents in tool results followed three days later, in 1.11.0 on 2025-09-05.